A bookkeeping app runs a Claude agent that reconciles a shop's monthly accounts. Halfway through, the owner finds a second bank export she forgot to include. The developer's current fix is to start a new run with both files.

Claude Managed Agents lets the app attach an uploaded file to a session (one running instance of an agent) that is already open. In the Anthropic Go SDK the call is `client.Beta.Sessions.Resources.Add`, given the session ID and the ID of a file uploaded earlier with `client.Beta.Files.Upload`:

```go
resource, err := client.Beta.Sessions.Resources.Add(ctx, session.ID, anthropic.BetaSessionResourceAddParams{
    BetaManagedAgentsFileResourceParams: anthropic.BetaManagedAgentsFileResourceParams{
        FileID: file.ID,
    },
})
if err != nil {
    panic(err)
}
fmt.Println(resource.ID) // "sesrsc_01ABC..."
```

The returned `resource.ID` is a session resource ID, which starts with `sesrsc_`. It identifies the attachment, and it is the value to keep if the app later detaches the export.